For a tutoring app, Mei-Lin wants to learn whether the model's reasoning step is worth the wait on short questions. She is comparing three Claude models and isn't sure which alternative to try for each.

On the Claude API, that step is called thinking and is controlled by the request parameter `thinking={"type": ...}`. The Claude Cookbook's latency optimization notebook uses `"adaptive"` as its baseline type and pairs the alternatives with specific models: `"disabled"` (thinking off) for Claude Haiku 5.5, and `"between_tools"` for Claude Sonnet 5.5. In Python, her comparison settings look like this:

```python
baseline = {"model": "claude-opus-5-5",
            "thinking": {"type": "adaptive", "display": "omitted"}}
haiku_off = {"model": "claude-haiku-5-5",
             "thinking": {"type": "disabled"}}
sonnet_alt = {"model": "claude-sonnet-5-5",
              "thinking": {"type": "between_tools"}}
```

She then times each setting and grades its answers, since a faster one is useful only if it stays accurate.